**One agent and one environment for five providers: the webhook-demo directory**

The anthropics/claude-quickstarts repository on GitHub includes demos that run managed-agent sessions on infrastructure you control. Five of them are webhook-started providers: `cloudflare-containers/`, `cloudflare-worker/`, `daytona/`, `modal/` and `vercel/`. All five run the same demo agent against the same self-hosted environment, and both resources are declared a single time, in `managed-agents/self-hosted-sandboxes/webhook-demo/`.

Two files in that directory hold the declarations. The first, `agents/webhook-demo.md`, is the agent. It has two parts with separate jobs: the frontmatter at the top of the file is the agent's configuration, and the prose is the agent's system prompt.

The second file, `environments/webhook-demo.yaml`, is the self-hosted environment. This environment is a work queue, and whichever provider you deploy is the one that drains it.

The files become real resources through the `ant` CLI's `ant apply` command, which records the IDs of what it creates in a lockfile named `claude-lock.json`. That record matters when the agent needs a later change. You edit `agents/webhook-demo.md` and run the command again from `webhook-demo/`:

```sh
ant apply .
```

The second run publishes a new version of the same agent, because `claude-lock.json` remembers which resources the two files became.